The Amazon Bedrock user guide is the reference for regional availability of Claude models on Amazon Bedrock. It lists, for each AWS Region, the Claude models that Amazon Bedrock offers there. A developer who plans to call a particular Claude model through Amazon Bedrock from a particular AWS Region can open this guide to confirm that the model is available in that Region.